Jonas builds data pipelines. He knows which version of a list his team wants, and now he needs the actual file on disk so that a loading step can read it.

For that he uses Download Eligibility List, a beta endpoint under User Profiles in the Claude API. It downloads the file belonging to one version of an eligibility list:

```
GET /v1/user_profiles/eligibility_lists/{eligibility_list_id}/content
```

The version's ID goes in place of `{eligibility_list_id}`. The trailing `/content` is what separates this call from Get Eligibility List, which has the same path without it and reads the version. Once the file arrives, Jonas checks its length and SHA-256 against the version's `file.size_bytes` and `file.sha256`. The endpoint can be called only by platforms that Anthropic has approved for this.